**I've worked with a few shopping integrations. Am I right that the Shop plugin for Claude has tools for orders and the account as well as for finding products?**

Yes. The Shop plugin on the Claude marketplace lists three catalog and product tools, `search_catalog`, `lookup_catalog` and `get_product`. Alongside them it lists `search_orders`, which is named for orders, and `get_account`, which is named for the account. Those five tools sit in the same tool list as the plugin's cart, checkout and spend-request tools. Note that the catalog has two tools, one with "search" and one with "lookup" in its name, while orders and the account have one tool each.